`claude plugin install` is the command that tests whether Claude Code offers an earlier compatible release of a plugin. First install a Claude Code version, v2.1.323 or later, that the earlier release supports and the newest release doesn't. Add the marketplace from its git host. Then, while the plugin is not yet installed, run the install in a shell:

```bash
claude plugin install deploy-helper@your-marketplace
```

Check the output for text such as `Installed 1.4.0, the newest that works on your version`.